Cloud recording in a Zoom Video SDK for Web app works only if recording is enabled on the Zoom account, so an app should confirm availability before it tries to start. According to the Zoom plugin's recording guide in the anthropics/knowledge-work-plugins repository, the check to run ahead of `startCloudRecording()` is `recordingClient.canStartRecording()`. The plugin's React example stores the answer in state and uses it to gate the host's buttons:

```typescript
setCanRecord(recordingClient.canStartRecording());
```